**I figured `auto` was the "off" position for Claude's tool calling, since it doesn't force anything. Tools still get called, though. Which setting did I want?**

You wanted `none`. In the Claude Messages API, that's the `tool_choice` option under which Claude can't call tools. `auto` only makes a call optional: Claude weighs the request and may well use a tool.

The four options line up this way:

- `none`: no tool calls.
- `auto`: a call is optional, and Claude decides.
- `any`: a call is required, and Claude picks the tool.
- `tool`: a call to the one tool you name is required.

Two cautions apply when you switch. Changing `tool_choice` between requests invalidates cached messages under prompt caching. Also, some models, such as Claude Opus 5.6, reject `any` and `tool` with a 400 error.